Wei leads the engineering team at a travel startup, and his developers share a Claude Console account in which he is an Admin. He wants them to re-enter their credentials weekly and has been reminding them in Monday meetings, with mixed results.

Console Admins can enforce this with Shortened session length, a setting that limits the maximum session length for all users in the organization. In Console, Wei does the following:

1. Log in to the Console account as an Admin.
2. Open the Security page.
3. Find the Policies section.
4. Click "Enable" next to Shortened session length and choose a duration from the dropdown, in his case 7 days.
5. Confirm by clicking "Enable."

Any session already older than seven days expires right away, and those developers are directed to sign in again.